`read:org_audit` is a scope that calls for substitutes when a Claude Admin API key holding it is replaced by a key under Centralized Management, the kind created at admin.claude.com that works across all organizations under a parent. Select these scopes instead:

- `read:compliance_activities`
- `read:compliance_user_data`
- `read:compliance_org_data`
- `read:rbac_groups`

If the program reads members, invites, or custom roles, also create a `read:members` key in each organization.